**Script failed versus sandbox failed: how do I tell them apart in Claude's code execution tool?**

Check the `type` of the `content` object inside the tool result block. When a Bash command ran and exited badly, the content is a normal `bash_code_execution_result` with a non-zero `return_code` and error messages in `stderr`. When the tool call itself hit an error, the content has an error type and an `error_code` instead:

```json
{
  "type": "bash_code_execution_tool_result",
  "tool_use_id": "srvtoolu_01VfmxgZ46TiHbmXgy928hQR",
  "content": {
    "type": "bash_code_execution_tool_result_error",
    "error_code": "unavailable"
  }
}
```

The outer block is still `bash_code_execution_tool_result`, so the outer type alone won't distinguish the two cases. The `tool_use_id` links the error to the call that caused it. In this example, `unavailable` means the tool is temporarily unavailable.